One credential inside a Claude Tag bundle is identified by two IDs, as the path `/v1/organizations/claude_tag/bundles/{bundle_id}/credentials/{credential_id}` shows. Removing it sends `DELETE` and, in Anthropic's Rust SDK, yields `BetaClaudeTagDeletedBundleCredential` from `delete(CredentialDeleteParams)`. Reading it with `GET` or changing it with `POST` yields `BetaClaudeTagBundleCredential`, from `retrieve(CredentialRetrieveParams)` and `update(CredentialUpdateParams)` in that order. The beta accessor holding these methods is `client.beta().organization().claude_tag().bundles().credentials()`.

```rust
// params is a CredentialUpdateParams
client.beta().organization().claude_tag().bundles().credentials().update(params).await
```